Parking-ticket appeals at a city startup are triaged by a Go worker that calls Claude. Its container has `ANTHROPIC_API_KEY` in the environment, and the egress gateway, which another team owns and won't modify, checks `X-Api-Key`.

The Anthropic Go SDK release for Claude API version `2026-10-21` sends keys from `option.WithAPIKey` and `ANTHROPIC_API_KEY` as `Authorization: Bearer <key>`. Two client options restore what the gateway expects:

```go
client := anthropic.NewClient(
	option.WithHeader("X-Api-Key", apiKey),
	option.WithHeaderDel("Authorization"),
)
```

`option.WithHeader` writes the key into `X-Api-Key`. `option.WithHeaderDel("Authorization")` matters because of the environment variable: it stops a key found in `ANTHROPIC_API_KEY` from going out as well.

This setup does not reach `environments.WorkPoller` or `environments.EnvironmentWorker`. Each is given its own key, and a hand-set `X-Api-Key` is left out of the requests they make themselves.